Cross-app mode in Claude for Microsoft 365 lets Claude coordinate between the Claude for Excel, Claude for PowerPoint, Claude for Word, and Claude for Outlook add-ins. Within a single conversation, Claude can read from one of these apps and make changes in another. The user does not have to switch between apps and supply the same context again at every step. The mode needs a paid Claude plan (Pro, Max, Team, or Enterprise) and a direct sign-in with a Claude account.